**Two separate questions after a failed plugin upload**

A failed upload to the Claude Plugins API raises one question about storage and another about registration. They have different procedures.

*Were the files stored?* The method follows the endpoint. A failed Create a plugin request is checked by sending the create again and reading what comes back. A failed Create a version request is checked by listing the plugin's versions and comparing them with the `latest_version_id` noted before the upload. A response header of `x-should-retry: false` blocks neither method, since it only warns against an unchecked repeat. If the list contains a newer version that is yours, you keep it and skip a second upload.

*Can members use the skills?* Registration is the step in which the server registers a version's skills with claude.ai so that members can use them. A failed upload can leave the files stored and this step incomplete, and no field reports whether it finished. When your upload proves to be stored but members cannot use the skills, apply the troubleshooting steps for the `registration_pending` error:

1. Rule out the version's content scan and the plugin's installation settings.
2. If the plugin is not pinned, upload the same files again as a version, which runs the registration again. This stores one more identical version that is normally served at once, and members can then lose the plugin because of content scanning.
3. If the plugin is pinned, meaning that setting `served_version_id` fixed its served version, upload the files as a new version and then set `served_version_id` to it. While a plugin is pinned, neither an upload alone nor setting the version already served registers anything.